**Can I get the same numbers that `/context` shows, but from my TypeScript code?**

Yes. In the TypeScript Agent SDK (`@anthropic-ai/claude-agent-sdk`), call `getContextUsage()` on the `Query` object that `query()` returned. The method's return type is `SDKControlGetContextUsageResponse`.

```typescript
// q is the Query object that query() returned
const usage = await q.getContextUsage();
console.log(usage.totalTokens, usage.percentage);
```

When you leave the `detail` argument at its default, the response includes the payload that Claude Code renders for the `/context` command in an interactive session. That means you receive the token counts along with display fields such as `color` and `gridRows`. Claude Code uses those display fields to draw the `/context` usage grid.